**What does `read_only` actually do for a memory store on my own host?**

*New to this. I run Claude Managed Agents (beta) in a self-hosted sandbox and attached a memory store with `access: "read_only"`. What stops the agent from changing it?*

Two protections apply. First, the agent's `write` and `edit` tools refuse to change any file inside that store's directory. Second, the worker, which is the process on your host that downloads stores into the sandbox and syncs them, never uploads anything from that directory, so the store itself stays as it was.

The refusal belongs to those two file tools. It is not a lock on the filesystem, and a `bash` command can still alter the downloaded copy on disk, though that change is never sent to the store.